**Q: I'm new to this repo and tried to start Claude's PR Steward on a GitHub pull request. It replied `PR Steward didn't start: only someone with write access`. Should I just retry?**

Retrying from an account without write access won't fix that one. A person who has write access to the repository needs to start PR Steward, either by adding the `claude-pr-steward-watching` label or by commenting `@claude steward` on the pull request.

A plain retry is the right response to a different message. When the comment reads `Claude PR Steward couldn't start, so it isn't watching this pull request`, add the `claude-pr-steward-watching` label or comment `@claude steward` to try again.